For work with subscriber lists and segments, Claude has the tools `list_subscriber_lists`, `get_segmentation_capabilities`, `preview_segment` and `create_segment` available through one marketing plugin. The same plugin supplies `audit_campaign` and `call_get_api`, plus three tools whose names start with `get_campaign_`: `get_campaign_screenshot`, `get_campaign_content` and `get_campaign_performance`. All nine appear in the tool list of the Campaign Monitor plugin in the Claude marketplace.